Shipping new constituent-facing services "in days instead of quarters" is Anthropic's description of one thing that state, local and education (SLED) IT and digital services teams are doing with its agentic coding tool, Claude Code. The same teams, Anthropic says, also use the tool to understand the legacy systems they run and to change them safely. Both uses are the topic of a demo-first session that was held live and can be watched on demand, under the title "Claude Code for State and Local Governments."